**Q: Is it fine to name actual tools and file paths in an agent's system prompt? I had the impression that plugin-dev's guide prefers that to general instructions.**

Your impression is right. Under the heading "Actionable Instructions", the system prompt design guide in the plugin-dev plugin (`system-prompt-design.md`, part of the agent-development skill) says to give concrete steps, and its good examples name both tools and a path:

```
✅ Read the file using the Read tool, then search for patterns using Grep
❌ Analyze the code

✅ Generate test file at test/path/to/file.test.ts
❌ Create tests
```

The first preferred instruction names the Read tool and Grep and puts them in order. The second states where the test file belongs, which "Create tests" leaves open.